**Troubleshooting communication problems in MCP Working and Interest Groups**

These entries apply to Model Context Protocol (MCP) Working Groups (WGs) and Interest Groups (IGs) under SEP-2149, a Final process proposal created 2025-01-15. It records the design as accepted and does not reflect later changes.

**A detailed technical question on Discord has gone unanswered.**
A group's Discord channel, named `#{name}-wg` or `#{name}-ig`, is meant for quick questions and coordination, and responses there are best effort. Long-form technical discussion belongs in GitHub Discussions, where the expectation is weekly triage.

**The group has no space of its own on GitHub.**
Besides Discord, a group can establish its own category in GitHub Discussions. Its Leads are granted the roles needed to manage and moderate discussions.

**A meeting was announced four days before it takes place.**
That notice is too short. Every group meeting must appear on meet.modelcontextprotocol.io at least 7 days in advance, whatever its format or frequency.

**Members from one company want to hold a group meeting among themselves.**
Group meetings must be open to all community participants. Closed and organization-internal meetings are not allowed.

**Nobody can find the agenda.**
Agendas must be published and publicly available. The expected place is a GitHub Discussion in the Meeting Notes category of the modelcontextprotocol repository, which should contain the agenda or a link to it.

**Notes were posted three days later in a new thread.**
Two rules were missed. The deadline for notes is 48 hours, and they must be published to the same discussion as the agenda.